The example Bundle Domain in the response of Get Bundle Domain, a beta Claude Tag endpoint in the Claude API, is an allow rule with `read_only` set to `false`. A Bundle Domain is a network rule of a Bundle. Its `match` lists one host, three methods, one path pattern and one port, with a null condition. This excerpt shows those fields:

```json
"action": {"type": "allow"},
"match": {
  "condition": null,
  "hosts": ["example.com"],
  "methods": ["GET", "HEAD", "OPTIONS"],
  "path_patterns": ["^/docs(/|$)"],
  "ports": [443]
},
"read_only": false
```